**I've shipped Android apps for years and like to check primary documentation. My understanding is that the Zoom plugin's Android video skill links out to Zoom's own docs. Is that so, and where exactly?**

Yes. Under its "Key Sources" heading, the `zoom-video-sdk-android` skill lists three items. The docs are at https://developers.zoom.us/docs/video-sdk/android/, and the API reference is at https://marketplacefront.zoom.us/sdk/custom/android/index.html. The third item is local: `../SKILL.md`, the skill file one directory up, labeled as the broader guide. The Android skill lives at `partner-built/zoom-plugin/skills/video-sdk/android/SKILL.md` in the partner-built Zoom plugin of Anthropic's `knowledge-work-plugins` repository, so that relative path points to the `SKILL.md` in the parent `video-sdk` folder.